**Before I recommend it to my lab, can someone outline how AI Fluency for Scientists is organized?**

Claude Academy's AI Fluency for Scientists (beta) has six sections:

1. **Lay the groundwork:** plan how you will collaborate with AI and set rules for which data you share.
2. **Give AI the context and goals it needs:** learn what an AI must know to help, and make that context persist between sessions.
3. **Build good habits for working with AI:** seven habits that apply to any AI tool.
4. **Learn to work agentically:** hand over a whole workflow and judge the result.
5. **Find the edge of Claude's evolving capabilities:** see first-hand how far AI can go today.
6. **Set benchmarks for the progress that matters to you:** measure new models on your own tasks.